# Briefing: Zoom Whiteboard MCP Endpoint, Tools and Scopes

**Subject.** Zoom Whiteboard MCP is one of the MCP (Model Context Protocol) servers bundled with the Zoom plugin, a partner-built Claude plugin kept in Anthropic's knowledge-work-plugins GitHub repository.

**Token.** The plugin's README says to export bearer tokens for the Zoom surfaces Claude should use before using the bundled servers. For whiteboards the line is:

```bash
export ZOOM_WHITEBOARD_MCP_ACCESS_TOKEN="your_zoom_user_oauth_access_token"
```

**Endpoint.** The plugin documents its Whiteboard tool catalog as the current `tools/list` result from `https://mcp-us.zoom.us/mcp/whiteboard/streamable`. A `tools/list` request asks an MCP server to report the tools it offers.

**Tools.** By the plugin's account, the server exposes eight tools. Grouped by the verb in their names, they are:

- List: `list_whiteboards`
- Get: `get_a_whiteboard`
- Update: `update_a_whiteboard_metadata`
- Create: `create_a_whiteboard`, `create_a_whiteboard_by_script`, `create_a_whiteboard_for_brainstorming`, `create_a_whiteboard_for_meeting_summary` and `create_a_whiteboard_for_strategy_analysis`

The plugin's reference warns to validate the request schema before using any of the update and create tools.

**Scopes.** Scopes are the named permissions associated with an access token. The plugin's reference reports that the protected-resource metadata for Whiteboard MCP advertised three of them, which it lists under the heading "Supported Scope Families Advertised by Whiteboard MCP". In the order given, they are `whiteboard:write:whiteboard`, `whiteboard:read:list_whiteboards` and `whiteboard:read:whiteboard`.

**Counts to remember.** The Zoom plugin's Whiteboard MCP tools reference records one endpoint, eight tools and three advertised scopes.